**Q: Wasn't Courier one of the systems Datadog had agents build?**

No, Courier was built completely by hand and from scratch, and it took one year. Datadog introduced this distributed queuing system in 2024. Sesh Nalla, Datadog's VP of engineering, said in a July 2026 claude.com article: "The difficulty was not building the parts; it was making the interactions between them observable, testable, and verifiable." The team therefore was rigorous with formal modeling and simulation. It identified the parts where mistakes would be expensive or hard to reverse and raised the rigor there. Courier was the first of three projects on Datadog's path to Temper, its kernel for agent-written specifications.